**Q: How do I see what's inside a Claude Code plugin and how many tokens it will cost me?**

A: Run the command added in Claude Code 2.1.139:

```bash
claude plugin details <name>
```

It shows the plugin's component inventory along with its projected per-session token cost. That figure is a projection for a session, not a record of past use.

Installation became more forgiving in the same version. When you run the command below, Claude Code auto-refreshes the marketplace and retries before it reports the plugin as not found:

```bash
claude plugin install <name>@<marketplace>
```